**Q: We're adding Zoom's Meeting SDK to an existing app. Which environment variables hold the SDK credentials?**

Use `ZOOM_SDK_KEY` and `ZOOM_SDK_SECRET`. The Zoom plugin in the anthropics/knowledge-work-plugins repository, a partner-built Claude plugin for Zoom integrations, includes an environment variables hub that maps common `.env` keys to the Zoom products that typically use them. The hub assigns this pair to the Meeting SDK or SDK-based products and says that both values are found in Zoom Marketplace under the SDK app credentials.

```
ZOOM_SDK_KEY=your_sdk_key
ZOOM_SDK_SECRET=your_sdk_secret
```

For details specific to the Meeting SDK, the hub links to the `meeting-sdk` skill's own `references/environment-variables.md` file.